**Troubleshooting: a usage and cost script fails after moving to Claude Models on Google Cloud (Anthropic managed)**

*Situation.* A reporting job that pulls usage and cost figures was written for an organization on the first-party Claude API. It has been pointed at Claude Models on Google Cloud (Anthropic managed), the Anthropic-run Claude API accessed through a Google Cloud project, and it no longer works. Check these four causes in turn.

**Is the job still sending a key?** Neither ordinary API keys nor Admin API keys are accepted here. Replace key-based authentication with Google Cloud credentials.

**Does the calling identity have the right role?** An identity that holds one of the predefined IAM roles doesn't necessarily have reporting rights. Among the three predefined roles, usage calls, cost calls, and Safety Cases API (beta) calls are permitted by `roles/claude.admin` alone. If the job's identity holds one of the other two, that explains the failure.

**Does the base URL include a workspace?** Usage and cost endpoints are addressed through the base URL without the workspace. The same form applies to the workspace and rate limit endpoints, the Activity Feed, and the Safety Cases API, so a shared client configuration for those calls should omit the workspace as well.

**Is the job asking the legacy API for costs?** From the legacy Usage and Cost API, this offering supports just the usage endpoint. A job that retrieves usage successfully and then fails on the legacy cost call has hit that boundary. The other reporting option on this offering is the Usage and Cost Analytics API, which is in beta.